User OAuth and Admin OAuth are two Zoom OAuth types, and the scopes reference in the Zoom plugin for Claude (anthropics/knowledge-work-plugins) says that different types have different scopes available. A scope is a permission an app requests during authorization. User OAuth scopes have no suffix, as in `meeting:read`, and reach only the authenticated user's data. Admin OAuth scopes end in `:admin`, as in `meeting:read:admin`, and reach data for all users in the account.